"Group DMs aren't supported yet. Try a channel or a 1:1 DM instead." is a reply Claude Tag can give when someone mentions `@Claude` in a Slack group DM. Claude does work in group DMs it has been added to. The message means that something about this particular conversation keeps Claude from answering: either who is in the group DM, or how Slack shares it.